Section 8.3, Adverse Events and Serious Adverse Events, has nine subsections in the table of contents of the clinical-trial-protocol skill from Anthropic's anthropics/healthcare repository. They are 8.3.1 Definition of Adverse Events (AE), 8.3.2 Definition of Serious Adverse Events (SAE), 8.3.3 Classification of an Adverse Event, 8.3.4 Time Period and Frequency for Event Assessment and Follow-Up, 8.3.5 Adverse Event Reporting, 8.3.6 Serious Adverse Event Reporting, 8.3.7 Reporting Events to Participants, 8.3.8 Events of Special Interest and 8.3.9 Reporting of Pregnancy.